**Review comments on a draft runbook for Claude for Government tenant administrators**

The draft describes how a tenant administrator works inside the organization admin portal, the portal that manages one organization. Five lines need correction.

**Draft:** "Ask the organization's owner to open the portal for you."
**Comment:** This is unnecessary. A tenant administrator can open the portal for any organization in the tenant.

**Draft:** "Always begin by picking the organization in the switcher."
**Comment:** Add the condition. The organization switcher appears at the top of the admin view when the tenant has more than one organization.

**Draft:** "Changes made while acting as an organization are logged under that organization's owner."
**Comment:** Incorrect. The changes apply to the organization being managed, but the actor in the audit trail is the tenant administrator's own identity.

**Draft:** "Create an Admin API key so that our script can change product settings."
**Comment:** The keys created and managed on **Admin API keys** are read-only, and tools use them with the Compliance API and the Analytics API. Product settings, such as which products members get, are adjusted on **Config**, and they apply to everyone in the organization. If the aim is only to look at requests, tokens and top users over time, the **Analytics** page already shows them for the organization.

**Draft:** "Use the switcher to get back to the tenant or user view."
**Comment:** The switcher chooses among organizations. The links for changing views are in the page footer: **Switch to user view** for the user view and, for tenant administrators only, **Switch to tenant view**.